**Q: I put `CLAUDE_CODE_ENABLE_TELEMETRY` in our repo's project settings so everyone exports OpenTelemetry data. Nothing is exporting. Did I typo it?**

Probably not. Claude Code 2.1.282 (September 24, 2026) changed project and local settings to ignore OpenTelemetry variables that turn on export, set the export endpoint, or capture content. `CLAUDE_CODE_ENABLE_TELEMETRY` and the `OTEL_LOG_*` variables are examples, so placing them in those files no longer has an effect.

The same release added ways to see what happened. A startup notice, plus entries in `/status` and `claude doctor`, listed the telemetry variables in a project's settings files that were ignored or that turned telemetry off. Run `claude doctor` and check whether your variable appears there.